Keeping the source aspect ratio when resizing, cropping to the relevant screen region or capturing at a lower DPI before downscaling, and turning on `enable_zoom: True` in the computer tool configuration for dense UIs all address one problem. They answer three likely causes: distortion from a forced non-native aspect ratio, detail lost from 4K+ screenshots, and very small targets such as toggles, icons or checkboxes. Anthropic's computer use best-practices guide of May 13, 2026, written for Claude Opus 4.7 and the 4.6 family, recommends them when clicks fall in about the right area yet miss the target.